Discover, describe, invoke read, and invoke write are the four endings in a family of tool names: `capabilities_discover`, `capabilities_describe`, `capabilities_invoke_read`, and `capabilities_invoke_write`. These capability tools are listed next to meeting tools such as `search_meetings` and `meeting_create`. The connector they belong to is Zoom for Claude, offered through the Claude marketplace for searching, recapping, and acting on Zoom meetings.